**Q: We reuse a lot of cached prompt content. What does reading from the cache cost on Claude Fable 5.1, and can I use that number for our other Claude models?**

A: On Claude Fable 5.1, cache reads cost $0.25 per million tokens. A cache read is the reuse of content that has already been cached. Anthropic's changelog presented the figure as a drop that came with Fable 5.1 and Claude Mythos 5.1, the model for Project Glasswing participants. The main price of both models is $10 / $50 per million tokens, the same as Claude Fable 5.

Don't carry the $0.25 rate over to your other models. The price of a cache read differs by model, so no single figure holds for all of them.